Having written one "refuse and explain" script, Daniel attaches it to several Claude Code hook events, the lifecycle points where Claude Code runs user-defined commands. It stops some things and seems useless on others.

```bash
echo "Not allowed here" >&2
exit 2
```

Exit code 2 is how a hook signals "stop, don't do this," but its effect depends on the event. Some events are actions that can still be blocked: on `PreToolUse` the tool call hasn't happened yet, so exit 2 blocks it. Others already happened or can't be prevented: on `PostToolUse` the tool already ran, so exit 2 only shows stderr to Claude. Daniel has to check each event separately.

One complication applies. If a hook exits 2 and also sets `continue: false` in its JSON output, the result can differ from the event's usual behavior.